To learn whether an outsider could gain a foothold in its systems, a security team can send an AI offensive agent against its own perimeter under an attacker's conditions, meaning no credentials and no source access. Left to act as an attacker would, the agent determines what can be reached, fingerprints those targets, and tries to link its findings into a way in. Anthropic's post "Preparing your security program for AI-accelerated offense" recommends this exercise under the name autonomous external red-teaming.